Thinking blocks are to be expected in every Claude Opus 5.6 response, so handle them and budget for their tokens when Messages API code comes from Claude Opus 5, 4.8, 4.7, 4.6, 4.5, 4.1, Claude Sonnet 5.5, or Claude Sonnet 5. If your app shows thinking or the text between tool calls, ask for summaries with `display` (Ruby: `display_`; C#, Go: `Display`). From those models and also Claude Opus 5.5, show progress and avoid timeouts if you stream summaries, use LiteLLM, or have a client that waits for text.